A connected app in Salesforce, or alternatively an External Client App, is the source of the credential for Claude Tag's Salesforce connector. The admin creates the app, enables the OAuth 2.0 client credentials flow on it, and sets a dedicated integration user as its run-as user. Salesforce covers the procedure in its own guide, titled "Configure a Connected App for the OAuth 2.0 Client Credentials Flow".